Which package does a TypeScript project install when Claude is accessed through a cloud provider? The answer depends on the offering, and both AWS and Google Cloud have two. On AWS, Amazon Bedrock uses `@anthropic-ai/bedrock-sdk`, while Claude Platform on AWS uses `@anthropic-ai/aws-sdk`, available in beta. For Claude Models on Google Cloud, the Google managed offering uses `@anthropic-ai/vertex-sdk` and the Anthropic managed one uses `@anthropic-ai/google-cloud-sdk`, whose client is in beta. Microsoft Foundry uses `@anthropic-ai/foundry-sdk`. Together, these five packages, each with a client of its own, are the Anthropic TypeScript SDK's platform integrations.